Standard data retention policies apply when a member of a Claude for Enterprise organization opens a chat in the Claude mobile apps, in Claude Desktop, or on claude.ai. The same is true of a Cowork session. This holds even if the organization has Zero Data Retention (ZDR) turned on, because ZDR covers Claude Code inference and leaves chat conversations and Cowork outside its scope.